Azure Skills is a plugin listed in the Claude plugin marketplace, at claude.com/marketplace/plugins/azure-skills. Its listing describes it as a "Microsoft Azure MCP integration for cloud resource management, deployments, and Azure services." The description names three areas of coverage: managing cloud resources, handling deployments, and working with Azure services. The cloud platform that Azure Skills integrates with is Microsoft Azure, and the form of that integration is MCP.